A Console Admin API key, an `org:admin`-scoped access token, and an organization-scoped personal or service account key have something in common: each can authenticate to Anthropic's Admin API. Personal and service account keys act with whatever permissions their user or service account holds. One of these credentials is needed for `/v1/organizations/usage_report/claude_code`, because the Claude Code Analytics API is an Admin API endpoint.